**A `_meta` deprecation field in MCP responses was only an example**

Flagging deprecated features directly in Model Context Protocol responses would warn implementers whom official SDKs and the changelog miss. One illustration of the idea is a deprecation field under `_meta`, similar in purpose to the `Warning` header in Kubernetes. The illustration appears in the open questions of SEP-2596 (Specification Feature Lifecycle and Deprecation Policy, created 2026-04-17), which did not specify any such field. Adding a signal on the wire would take a Standards Track change, and SEP-2596 is a Process proposal.